The Uber plugin in the Claude marketplace gets Uber price and time estimates for any ride option. Its listing states that it provides accurate, real-time Uber fare estimates between any two locations in the United States. The geographic scope named in that description is the United States, and the estimates cover both what a ride costs and how long it takes to arrive.